**Q: Can a Claude Code slash command really be just a prompt, with no YAML header?**

Yes. Frontmatter, the YAML metadata at the start of a command file, is optional. The frontmatter reference in the plugin-dev plugin's command-development skill gives a "Minimal Command" that needs none and consists of a single sentence:

```markdown
Review this code for common issues and suggest improvements.
```

One step up is what the reference calls a "Simple Command". It keeps the same prompt and adds only a `description` field between two `---` lines:

```markdown
---
description: Review code for issues
---

Review this code for common issues and suggest improvements.
```

The description says what the command does and is shown in `/help` output.